Skills for HTTP vals, cron/intervals, SQLite, email, OAuth, React UI, third-party integrations and templates on the Val Town platform are available in a single Claude marketplace plugin. According to Val Town's listing, these platform skills come bundled with the Val Town MCP server, so the server and the skills arrive together. Val Town made the plugin for building and deploying on its platform, and its name is Vals.